# Briefing: what people must decide in a Code Modernization project

The Code Modernization plugin for Claude Code reserves six decisions for a person and never makes them itself. A team using it should plan who owns each one.

1. **The five preflight answers.** `modernize-preflight <name> [target-stack] [--source <path>]` proves that a build works on the code and finds missing source files, but it also asks what only a person knows: is this the whole system or a slice, can it build and test here, is there custom build tooling, has anyone tried before, and is anything off limits. The README advises bringing an engineer who knows how the system is built and run for these first questions.
2. **The rules that look wrong**, handled in `review`.
3. **Approval of the brief.** `modernize-brief <name> [target-stack]` produces the phased plan for a steering committee, and nothing is built before it is approved.
4. **Acceptance of any difference.** Where the legacy code can run, `modernize-verify` feeds old and new code identical inputs and a script compares every byte. It masks only fields that must vary, such as timestamps and generated ids, lists each masked field, and can compare floating-point output within a declared tolerance. A difference that a person accepts is recorded together with the reason.
5. **The signature on the proof.**
6. **The security patch.** `modernize-harden <name>` scans the legacy system and prepares a reviewed patch, and the user applies it.

The proof keeps these items visible. Open questions, exit criteria and the sign-off appear as waiting for a person and are never ticked automatically. Verdicts are also computed afresh from current evidence on every run, with nothing inherited from a previous one.